A small-studio game developer has years of prototypes, half-finished tools and abandoned branches scattered around his hard drive. He has just added the Baton plugin to Claude Code and does not want to begin with an empty record while all that past work sits unlisted.

The skill for this moment is `baton-inventory`. Baton treats every task as a folder with a logbook, and `baton-inventory` maps the work already on the machine into such task folders. It categorises what it finds and reconstructs the logbooks. It is meant for two occasions: once, right after installing Baton, which is where he is now, and later whenever someone asks to find where past work lives, for example when he cannot recall which directory holds an old prototype.